Priya, a platform engineer at a logistics firm, is testing the company's LLM gateway with Claude Desktop. She asks Claude to fetch a web page, and the action shows as `Blocked`.

Her session ran in Auto mode, where the model provider behind the gateway reviews Claude's actions and returns a verdict on each. In her diagnostic report, `cli-diagnostics-log.txt` holds only a `requested` line for the `cli_api_auto_mode_server_check` event. Together with `Blocked` actions, this means that the session couldn't read the verdicts, or the response ended before they arrived.

Priya first searches the log for `cli_stream_failed` lines, which point to streaming and timeouts. Without them, she treats the case like `server_unrecognized_result`: she turns off **Server-side Auto mode checks** for now if Claude Code's built-in safety check hasn't ended (it ends February 16, 2027), then compares what the gateway returned to the client with the Auto mode check requirements.